**`caller.type` values**

`caller.type` reports how a tool was called. It belongs to the `caller` field, which the Claude API includes in every `tool_use` block. The value `"direct"` means traditional tool use, and `"code_execution_20260120"` means programmatic tool calling, where a script in the code execution container made the call. The programmatic value never changes with the request: declaring `code_execution_20260521` still yields `code_execution_20260120` in response blocks.

```json
{
  "type": "tool_use",
  "id": "toolu_xyz789",
  "name": "query_database",
  "input": { "sql": "<sql>" },
  "caller": { "type": "code_execution_20260120", "tool_id": "srvtoolu_abc123" }
}
```